**Retrospective: the fine-tuned summarizer that nobody updated**

This review covers a hypothetical firm that fine-tuned Claude to summarize commercial leases, declared the project finished, and reassigned the team.

**What the firm did well.** It picked a suitable technique. Fine-tuning is an advanced way to improve Claude's summaries: the model is trained on a custom dataset aligned with one organization's legal summarization needs, and it adapts to that use case. The firm ran the work on Amazon Bedrock, which is currently the only platform that offers fine-tuning of Claude. The engineers used the AWS launch blog for additional details: https://aws.amazon.com/blogs/machine-learning/fine-tune-anthropics-claude-3-haiku-in-amazon-bedrock-to-boost-model-accuracy-and-quality/

The firm also started at the right point, with error analysis. Reviewers collected summaries that were inadequate and sorted them into three groups:

- summaries that omitted a critical legal detail,
- summaries that misunderstood the context,
- summaries that used inappropriate legal terminology.

Those problem cases were compiled into the training dataset.

**What went wrong.** After launch, attorneys kept correcting weak summaries by hand, but no one saved those cases. The plan had a single training run and no owner for a second one. Fine-tuning is not a one-time process. While Claude goes on generating summaries, a team can keep adding the examples where it underperformed and refine the model further. A model that is highly specialized for the firm's legal summarization tasks is the result of that continuous feedback loop over time.

**Actions agreed.**

1. Attorneys flag each inadequate summary and note which kind of error it shows.
2. One engineer owns the dataset and adds the flagged cases to it.
3. The team fine-tunes again on Amazon Bedrock with the enlarged dataset, then resumes collecting.